**One reinstall, several error codes**

A background session that Claude Code tries to start while `npm install -g @anthropic-ai/claude-code` is replacing the binary doesn't always fail with the same code. `EACCES` is one possibility, but the message may name `ENOENT` or `ENOEXEC`, and Windows may report `EUNKNOWN` or `EPERM`. Retrying separates the cases on Windows: when `EUNKNOWN` keeps coming back, the reinstall isn't the explanation, and a software restriction policy blocking the program is the usual trigger.